A backend developer's fetch script printed whole documents on his staging server, which is a Glean-compatible backend. Against real Glean, the same call returns titles and links with no body text, and nothing in the script has changed.

The difference lies in how backends treat `POST /rest/api/v1/getdocuments`. The enterprise-search skill's API reference in Anthropic's anthropics/claude-tag-plugins repository explains that real Glean omits content unless it is requested, while compatible backends may always include it. His request never asked for the text, and the staging server supplied it anyway.

The fix is `includeFields`, an array of strings. The value `["DOCUMENT_CONTENT"]` asks for the full text:

```json
{
  "documentSpecs": [{"id": "12345"}],
  "includeFields": ["DOCUMENT_CONTENT"]
}
```

The text then arrives under each document's `content.fullTextList`, a list of plain-text segments in reading order.